`anthropic.String(previous.ID)` is the value given to `PreviousMessageID` on every turn after the first when using prompt cache diagnostics in the Claude Go SDK. Here `previous` is the response from the preceding turn, so each Claude API request is tied to the one before it. `Diagnostics` goes out on all turns, and the first turn sends the explicit null `param.Null[string]()` in that field.

```go
Diagnostics: anthropic.DiagnosticsParam{PreviousMessageID: anthropic.String(previous.ID)},
```